Pricing, at https://platform.claude.com/docs/en/about-claude/pricing, is where Claude Platform keeps its full price list, and that list includes batch discounts and prompt caching rates for Claude models. For Claude Sonnet 5, the Batch API takes 50% off input and output, a 5m cache write costs $2.50 per million tokens (MTok), a 1h cache write costs $4 / MTok, and a cache read costs $0.20 / MTok. Cache read rates vary from model to model, so the figure for another model should be taken from the Pricing page.